**Reaching a background session without its ID**

Remembering a few letters of a Claude Code session's name can be enough to address it from the shell. Starting with v2.1.290, a fragment of the name could stand in for the session ID, which saves looking the ID up for background sessions from agent view (research preview). The release added this to two commands, `claude logs` and `claude attach`. With a session whose name includes "review":

```bash
claude attach review
```